**Q: Cache hits vanish whenever we send a different effort value to Claude Sonnet 5.5. Bug?**

That's expected behavior. Effort is the setting that controls how much Claude Sonnet 5.5 thinks, and changing the top-level `effort` value from one request to the next invalidates the prompt cache. A per-message effort change, set through a per-message `output_config.effort`, switches levels mid-conversation and keeps the cache. It's in beta.

Two conditions apply. First, the new level stays in force for every later turn until another change replaces it. Second, per-message changes need adaptive thinking. If the request uses `thinking: {"type": "between_tools"}`, the setting that turns off up-front thinking, a per-message change to a different level returns a 400 error.